To find out who switched off the Compliance API in Claude Console, and at what time, check the Activity Feed. Recording of other activity stops while the Compliance API is off, yet two kinds of entry still get through: Access Transparency events and the record of the setting change itself. Both disabling and re-enabling produce that record, an activity named `org_compliance_api_settings_updated`.